Signing in to Claude Code through a browser can fail at the point where the sign-in returns to the program, and such failures count as authentication errors. If the browser cannot hand it back, the text is `The browser can't return the sign-in to Claude Code automatically`. If the receiving side does not start, the text is `Couldn't start the local listener that receives the browser sign-in. Try again.` or `Failed to start OAuth callback server`.